Dario, a product manager who likes to tinker, asks his team's containerized research agent about open-source language models. He launches the container again with "Now compare the top two," and the agent has no idea what he means.

Nothing is broken. He is using ephemeral hosting from the Claude Cookbook recipe "Hosting your agent", in which every `docker run` of the Claude Agent SDK agent starts a fresh session. A session is one conversation: its prompt history, tool calls and results. Ephemeral mode never carries one forward.

A chat-shaped agent needs a long-lived process that accepts follow-ups and resumes the right session each time. The recipe calls this hybrid mode, Tier 1b, and implements it in Python as a FastAPI server started with `docker compose up --build -d` from `hosting/docker`. That server has no authentication, so a gateway must supply it.